Serving an app under a URL prefix like `/my-app/` through nginx calls for changes on both the client and the proxy. For apps built on Zoom Realtime Media Streams (RTMS), the checklist has three items: proxy the WebSocket location in nginx, keep API requests on relative paths, and make the Socket.IO path agree with what nginx is configured to serve. This guidance appears under "Deployment with Reverse Proxy" in the RTMS quickstart of the Zoom plugin for Claude, in Anthropic's knowledge-work-plugins repository on GitHub.